**Billing broke after you swapped service accounts**

You chose a new operator service account for your OAuth app, and a server still holding the old account's credential now fails to bill customers through Claude Platform OAuth linked billing (beta). The Claude API accepts only two credentials for such requests: the app's operator service account and a customer's access token. A service account operating no OAuth app is refused, and so is an API key with no service account binding. Update the credential on the request, because a new link from the customer won't help. The error to look for is HTTP `403` with the code `user_profile_not_billable`.